# The approval callback in Python and TypeScript: a Claude Agent SDK comparison

The Claude Agent SDK hands tool approval requests to an application callback in both languages. The callback gets three arguments in each, with different names and return shapes.

| Aspect | Python | TypeScript |
| - | - | - |
| Option name | `can_use_tool` | `canUseTool` |
| Third argument | `context`, a `ToolPermissionContext` | `options` |
| Cancellation signal | Reserved for future use | `signal`, an `AbortSignal` |
| Allow | `PermissionResultAllow(updated_input=input_data)` | `{ behavior: "allow", updatedInput: input }` |
| Deny | `PermissionResultDeny(message="User denied this action")` | `{ behavior: "deny", message: "User denied this action" }` |

The first argument is the name of the tool Claude wants, for example `"Edit"`, and the second is that tool's parameters. In both languages the third argument can carry `suggestions`, proposed `PermissionUpdate` entries that avoid prompting again.

Python code imports `PermissionResultAllow`, `PermissionResultDeny` and `ToolPermissionContext` from `claude_agent_sdk.types`. TypeScript code can type its function with `CanUseTool` from `@anthropic-ai/claude-agent-sdk`:

```typescript
import type { CanUseTool } from "@anthropic-ai/claude-agent-sdk";

const handleToolRequest: CanUseTool = async (toolName, input, options) => {
  return { behavior: "deny", message: "User declined" };
};

const options = { canUseTool: handleToolRequest };
```

Here `options` inside the callback includes `{ signal: AbortSignal, suggestions?: PermissionUpdate[] }`. The results mean the same thing in both languages. Allowing executes the tool with the original or modified input, and denying prevents execution while Claude sees the message.

The input fields depend on the tool, and they are what an application can show the user before asking for a decision:

| Tool | Input fields |
| - | - |
| `Read` | `file_path`, `offset`, `limit` |
| `Edit` | `file_path`, `old_string`, `new_string` |
| `Write` | `file_path`, `content` |
| `Bash` | `command`, `description`, `timeout` |